Claude Desktop v2.9939.4 was released on 2026-09-27 and added support for the Claude Sonnet 5.5 model. The addition was listed among the release's General changes. This version bundled Claude Code 2.1.284, and it reported no user-facing changes specific to Cowork or to third-party (3P) deployments.